**So I've got documents I want specific fields out of, but I haven't written a schema for the output and I'm not keen to start from a blank page. Does Unstructured Transform refuse to extract anything until I supply one?**

You don't have to write the schema yourself. Unstructured Transform, a plugin in the Claude marketplace, can extract structured JSON from a document against a schema, which is the definition of the structure that the extracted data should follow. There are two ways to get that schema. You can provide your own, or the plugin can draft it for you. Someone who already has a schema for invoices can hand it over, and someone without one can have Unstructured Transform produce a draft.